Someone on a marketing team pastes the app's address into an ordinary browser, and the developer wants visitors like that to see a next step and not an endless loading message. The Hello World Zoom App in the Zoom plugin, a partner-built Claude plugin in anthropics/knowledge-work-plugins, has two fallbacks. Its `init()` function wraps Zoom Apps SDK setup in try/catch, and on an error it shows "Not running inside Zoom client" with an Install App link to `/install`. A timer covers the case where nothing has appeared after 3 seconds:

```javascript
setTimeout(() => {
  if (document.getElementById('content').textContent === 'Loading...') {
    document.getElementById('content').innerHTML =
      '<div class="error">SDK timed out. <a href="/install">Install App</a></div>';
  }
}, 3000);
```

The timer replaces the content only if it still reads "Loading...", so a page that has already rendered is left unchanged.